**I treat page text as untrusted in my Claude browser agent. Metadata like tab titles comes from the browser, so that's safe, right?**

That assumption is wrong. When you use the browser toolset (beta) in the Claude Python or TypeScript SDK, everything a page returns counts as untrusted, and tab titles are included.

Besides page text and tab titles, the untrusted material covers screenshots, console entries, network entries, and the names of downloads. Handle each with the same caution you already apply to the body text of a page. A related case is a `confirm` callback that asks a person to approve a call: escape every character outside printable ASCII in the URL and the input before display, since both can carry text from the page.